**Seat tiers** is the second step of the organization setup wizard in Claude for Government, coming after **Welcome** and before **Seats & credits**. It lists every seat tier available to the organization. An organization owner who wants to learn about creating and editing tiers finds that covered in the separate Seat tiers documentation page.